# Planning memo: Claude Code policy when developers use a cloud provider

An organization on Claude for Enterprise manages Claude Code with server-managed settings, which clients download from `api.anthropic.com`. Part of the team is moving to Amazon Bedrock and selects the provider through shell variables. That move affects policy delivery.

**What breaks.** Claude Code skips the settings fetch for any user whose shell exports a `CLAUDE_CODE_USE_*` provider variable or a non-default `ANTHROPIC_BASE_URL`. Both `/status` and `claude doctor` show that the fetch was skipped and why.

**What can't repair it.** Managed `env` blocks don't bring the fetch back. The server-managed one is part of the payload that the export blocks. The endpoint-managed one, deployed to devices by MDM, registry policy or a managed settings file, is applied only after Claude Code has checked eligibility. It alters which provider the session selects and leaves the fetch skipped.

**Available routes.**

- *Undo the export.* Where the variable is a leftover, the user removes it from the shell or sets it to `""` in the `env` block of user settings. User settings take effect before the eligibility check, so server-managed delivery resumes.
- *Use endpoint-managed settings for the policy itself.* Enforcement then doesn't wait on users to change their shells.
- *Run a Claude apps gateway.* This self-hosted gateway gives Amazon Bedrock, Google Cloud's Agent Platform, Microsoft Foundry and Claude Platform on AWS deployments the equivalent remote delivery. Gateway-signed-in clients fetch managed settings from it in place of `api.anthropic.com`.

**Availability risk with the gateway.** If the gateway is unreachable at startup, the client exits with an error even when it has cached settings. The hourly background refresh behaves the same on the gateway and Anthropic channels: it is fail-open.